A tabletop-game companion keeps each campaign in a message thread. After a refusal, the developer continues the same thread on another model and expects a discount that never arrives.

Fallback credit, a Claude API beta (`fallback-credit-2026-07-01`), returns a token on a refusal so that a retry avoids paying to cache the conversation twice, and message threads have their own rules for it. A continue request can't redeem the token. The retry has to be a request that creates a thread or one that uses no thread, and it must send the whole conversation along with the `system` and `tools` in effect.

A token from a thread is also single-use. A failure such as a timeout can consume it with no notice, so her code can't assume the token survived a timed-out retry. A later attempt may meet a 400 error or the reason `expired`.